A data engineer runs a nightly script that submits a heavy query and moves on without waiting. When the network drops, the script retries, and she worries that the same work will be submitted twice.

BigQuery's `jobs.insert` handles asynchronous submission, and the bigquery-api skill in claude-tag-plugins notes that supplying a `jobId` makes the insert idempotent, meaning a repeated request has the same effect as a single one. The endpoint is `POST /projects/{p}/jobs`, and its body has two parts: `configuration`, describing the work, and `jobReference`, holding `projectId`, `jobId` and `location`.

```
POST /projects/{p}/jobs
{"configuration": {...},
 "jobReference": {"projectId": "p", "jobId": "nightly_rollup_01", "location": "US"}}
```

She chooses the `jobId` herself and sends the same value on every retry.